Running a second coding task while the first is still in progress requires no waiting when each one has a separate session and a separate branch. Once you describe a task and press Enter, Claude clones the repositories you picked, executes the setup script if your environment has one configured, and gets to work. This is how tasks submitted to Claude Code cloud sessions are handled.